The three-step pattern is the usage model that the Zoom plugin's singleton hierarchy guide, part of its Meeting SDK Windows skill in anthropics/knowledge-work-plugins, gives for every Zoom Windows Meeting SDK feature. Code first navigates to a controller, the single shared object (singleton) for a feature. It then registers an event listener, following the observer pattern, and finally calls the controller's methods. Here `meetingService` is the `IMeetingService` object.

```cpp
// Step 1: Navigate to the controller (singleton)
IMeetingAudioController* audioCtrl = meetingService->GetMeetingAudioController();

// Step 2: Register event listener (observer pattern)
audioCtrl->SetEvent(new MyAudioEventListener());

// Step 3: Call methods
audioCtrl->MuteAudio(userId, true);
```